**Stopping a session from tracing its runner**

A session on a self-hosted Claude Code runner runs as the runner's user, and behind the self-hosted Agent Proxy (public beta) it must not be able to trace the runner. The control lives on the host, meaning the VM or the Kubernetes node, and goes into its image or startup configuration. It needs a kernel with Yama enabled, so change kernels when `/proc/sys/kernel/yama/ptrace_scope` is missing. The setting is `kernel.yama.ptrace_scope`, with a value of 1 or higher.